**Asking about part of a board, then carrying it elsewhere**

To question Claude about one region of a brainstorming board, a user drags a box around that region and asks. To keep going once the session ends, the user can have Claude convert the board into a doc or deck, or bring it into a tool such as Lucid, Miro, or Vani by Zoho. Both abilities belong to Claude Whiteboards, the shared board that Anthropic launched in beta on November 10, 2026.